A bookkeeper clicks "Export data" under Settings > Privacy in Claude Desktop and waits for a file to land in his Downloads folder. None appears. He checks his work inbox, finds it empty, and wonders whether the request failed.

A Claude data export doesn't download on the spot. Generating it can involve a small delay, and once processing finishes, a download link goes out by email. That message is sent to the address associated with the Claude account, which for him is a personal address and not the work one he checked.

One more condition applies when he opens the message. The link lets him download the data only while he is signed in to his Claude account, so he should sign in to the account he exported and then use the link.